`Bedrock\Client::withCredentials` is the factory in the Anthropic PHP SDK that builds a Claude client for Amazon Bedrock's `bedrock-runtime` endpoint. Its named arguments are `accessKeyId`, `secretAccessKey`, `region` and `securityToken`, the last of which carries the AWS session token. The returned client sends requests with `$client->messages->create`.

```php
<?php

use Anthropic\Bedrock;

$client = Bedrock\Client::withCredentials(
    accessKeyId: getenv('AWS_ACCESS_KEY_ID'),
    secretAccessKey: getenv('AWS_SECRET_ACCESS_KEY'),
    region: 'us-west-2',
    securityToken: getenv('AWS_SESSION_TOKEN'),
);

$message = $client->messages->create(
    maxTokens: 256,
    messages: [
        ['role' => 'user', 'content' => 'Hello, world']
    ],
    model: 'global.anthropic.claude-opus-4-6-v1',
);
echo $message->content[0]->text;
```

Models numbered 4.6 or lower, like this one, need the last major SDK version before API version `2026-10-21`.